**Questions and answers: using Claude with an Expensify account**

**Can Claude work with data held in Expensify?**
Yes, through the Expensify plugin listed in the Claude marketplace. The listing offers the Expensify MCP server, the piece that connects Claude directly to a user's Expensify account. Its stated purpose is searching and analyzing Expensify data.

**Does anything have to happen before a user can ask about their data?**
The account has to be connected first. The listing's description of what a user can ask begins with the condition "Once connected," so the questions described below depend on the Expensify MCP server being linked to the account. The marketplace page has an "Add to Claude" link.

**What can a connected user ask about?**
The listing says that questions can concern spending trends, invoices, receipts, reimbursements, expenses and reports, as well as trips, tasks and chats. A user who wants to know about a reimbursement or a trip, for example, can ask directly from Claude.

**How many tools come with the server, and what are they called?**
There are three. The marketplace listing names them as `GetCurrentUser`, `GetWorkspaceList` and `Search`.

**Is there one tool for each subject?**
No. The listing gives nine subjects that a user can ask about but only three tools, and none of the tool names mentions receipts, invoices, trips or any other of those subjects.